**Which fields do I get when a subagent finishes? I'm writing a SubagentStop hook in Python.**

In the Python Agent SDK (`claude-agent-sdk`), a `SubagentStop` hook receives a `SubagentStopHookInput`. It extends `BaseHookInput`, the set of fields shared by every hook input (such as `session_id`, `transcript_path` and `cwd`), and adds five required fields:

- `hook_event_name`, which is always `"SubagentStop"`
- `stop_hook_active`, a `bool`
- `agent_id`, the subagent's unique identifier
- `agent_transcript_path`, the path to the subagent's transcript file
- `agent_type`, the type of the subagent

Since all five are required, you can index them directly:

```python
from typing import Any
from claude_agent_sdk import HookContext


async def on_subagent_stop(
    input_data: dict[str, Any], tool_use_id: str | None, context: HookContext
) -> dict[str, Any]:
    print(input_data["agent_id"], input_data["agent_type"])
    print(input_data["agent_transcript_path"])
    return {}
```